`PROBE_DOMAIN` and `PROBE_CONNECT_TIMEOUT_MS` are two `.env` keys for the Zoom Probe SDK. They share a row in the environment variables hub of the Zoom plugin for Claude, a cross-product reference file in anthropics/knowledge-work-plugins. Under "Where to find", the hub gives "Product policy + Probe SDK diagnostics configuration" rather than a location in Zoom Marketplace.